An events coordinator at a trade association is testing a webinar sign-up form. She keeps registering herself to check each tweak, then flips her own approval status back and forth, and suddenly Zoom stops accepting her test entries.

She has most likely reached Zoom's per-registrant limits. The rate-limits reference in the Zoom Plugin, a partner-built Claude plugin in Anthropic's knowledge-work-plugins repository, states that Zoom limits registrant additions to 3 per day per registrant and registrant status updates to 10 per day per registrant. Both limits reset at 00:00 UTC.

These caps are counted for each registrant, separately from the per-second limits on endpoint categories. For her testing, that means she can add the same person three times and change that person's status ten times in a day, and after that she has to wait until 00:00 UTC before trying again with that registrant.